A design studio's producer, Tomás, has been relaying AI-generated status summaries to his team by hand. Whenever a designer objects to something, he carries the objection back and posts a new version. He wants the team to watch the work and correct it directly.

Tagging Claude in a Slack channel through Claude Tag, which is Claude working in a Slack workspace, gives him that. Work in a channel happens in the open: everything Claude does in the thread, including its checklist and results, is visible to everyone in the channel, and anyone can reply to steer it.

```text
@Claude where are we on the launch checklist? Pull what's still open from this channel and #design-review.
```

Tomás asking personally changes nothing about access. An admin sets what Claude can reach in each channel, and everyone who asks there gets the same access.